A question asked in ordinary words, followed by a structured answer built on real data, is the way of working that one Claude marketplace listing describes for SEO (search engine optimization) and market research. By the listing's account, tasks such as closing backlink gaps or tracking paid search moves are all handled through natural language. The plugin described there is Semrush.